Hana builds internal tools for a furniture wholesaler. Her MCP server opens a pool of database connections and keeps a cache of product lookups, and she has just learned that over HTTP her setup function runs again for each incoming request. She does not want to rebuild the pool and the cache that often.

In v2 of the MCP TypeScript SDK, `createMcpHandler(createServer)` does call the `createServer()` factory once per HTTP request, and the factory has to return a new `McpServer` each time. The mcp-builder skill's Node/TypeScript v2 guide therefore advises keeping the factory cheap. API clients, connection pools, caches and configuration are created once at module scope, outside the function, and the code inside the factory closes over them. Hana moves her pool and cache to the top level of the module, while the `McpServer` and its tool registrations stay inside `createServer()`.